`tool_choice` on Claude Fable 5.2 can't force a tool call. The Messages API returns a 400 `invalid_request_error` when it is set to `{"type": "any"}` or to `{"type": "tool", "name": "..."}`. Leave it on automatic selection:

```json
{"tool_choice": {"type": "auto"}}
```

For schema-valid JSON, combine that setting with strict tool use by setting `strict: true`, or use JSON outputs. Neither of those two options is available for Claude Fable 5.2 in an organization with customer-managed encryption keys.